`name`, in the YAML frontmatter of an Agent Skill's `SKILL.md` file on the Claude API, follows four rules. Its length is at most 64 characters. Its alphabet is lowercase letters, numbers and hyphens only. XML tags are not allowed in it. The reserved words `anthropic` and `claude` may not appear in it. A value such as `quarterly-report-2` satisfies all four. `SKILL.md` is the file at the top level of a Skill bundle, the directory you upload as a custom Skill.